A developer named Viktor maintains a client's Shopify store and is used to writing his own queries. He is looking at using Claude with the store and wants to know whether he would be limited to ready-made actions such as creating a product or listing orders.

The Shopify plugin for Claude includes more than those task-specific tools. Its Claude marketplace listing names four tools for GraphQL, a query language for APIs:

- `graphql_schema`
- `graphql_query`
- `graphql_mutation`
- `validate_graphql_codeblocks`

Their names refer to the schema, to queries, to mutations and to validating GraphQL code blocks. All four are spelled with underscores, unlike hyphenated tools in the same plugin such as `create-product` and `list-orders`. They make up four of the plugin's 24 listed tools, and the listing gives their names without parameters.